**Am I right that the enterprise-devops example plugin checks for secrets before a file gets written, not afterward?**

Yes. In `enterprise-devops`, the advanced Claude Code plugin example in the plugin-structure skill of Anthropic's plugin-dev plugin, the secret scan is registered under `PreToolUse`, the hook event that comes before a tool is used. The entry's matcher is `"Write|Edit"`, so it covers both the Write and Edit tools. The hook is a command hook that runs `hooks/scripts/security/scan-secrets.sh`, with `"timeout": 30`. This is the entry as it appears in the `PreToolUse` array of `hooks/hooks.json`:

```json
{
  "matcher": "Write|Edit",
  "hooks": [
    {
      "type": "command",
      "command": "bash ${CLAUDE_PLUGIN_ROOT}/hooks/scripts/security/scan-secrets.sh",
      "timeout": 30
    }
  ]
}
```